**Q: A teammate and I validated the same `marketplace.json`, which has a plugin path without `./` in front. She got a clear message about the prefix, while I only got `Invalid input`. Are there two separate problems?**

It's one problem, and you're probably on different Claude Code versions. Before v2.1.285, `claude plugin validate` printed the generic `Invalid input` for a relative-path plugin `source` that lacked the leading `./`. From v2.1.285 on, the same mistake gives `Invalid string: must start with "./"`.

The fix is identical either way: start the path with `./`. Only `"."` and a bare name under `metadata.pluginRoot` may omit it. On an older version, include the missing prefix among your checks whenever a `source` reports `Invalid input`.